**What follows Task 3 in the initiating-coverage skill**

Task 3 (Valuation Analysis) of the initiating-coverage skill in anthropics/financial-services supplies two later tasks. Task 4 (Charts) uses the valuation to create discounted cash flow (DCF) sensitivity heatmaps, the valuation football field, which plots the value range from each method, and scenario comparison charts. Task 5 (Report Assembly) integrates the valuation analysis into the final report. The price target and recommendation are the foundation of the final investment recommendation in the equity research report.